Each question in an eval has to become a messages list before it is sent to Claude. A Python f-string can handle the substitution by placing the changing value inside XML tags:

```python
<animal_statement>{animal_statement}</animal_statement>
```

The finished text is stored as `user_content` and wrapped as one user message:

```python
messages = [{"role": "user", "content": user_content}]
```

In "Building evals", a Claude Cookbook recipe from March 3, 2024, the function that performs both steps and returns the list is `build_input_prompt(animal_statement)`.